**`anthropic/alwaysLoad` in an MCP tool's `_meta`**

`"anthropic/alwaysLoad"` is a key that an MCP server author places in a tool's `_meta` object to control how Claude Code loads that one tool: upfront, or deferred until Claude finds it through tool search. This `tools/list` entry asks for upfront loading:

```json
{
  "name": "search_tickets",
  "description": "Searches the ticket tracker by keyword",
  "_meta": {
    "anthropic/alwaysLoad": true
  }
}
```

The key doesn't have the final say. Whoever adds the server to Claude Code can set `alwaysLoad` for the whole server in their own configuration, and that setting can override the author's value.